Some servers give the code running on them no signed identity token. That rules out Workload Identity Federation, the Claude API's short-lived-token method for CI, servers, and clusters, because it requires a token from an identity provider such as AWS or GitHub Actions. On a host like this, create a secret and send it with every Claude API request: the credential to use is a Developer API key.